**Q: Forgot to declare metrics in `_state.json`. Will my hillclimb report have none?**

It will still have metrics. When `_state.json` omits `metrics`, the built-in hillclimb adapter infers them from the union of the `grade` keys. If some results are graded under a key named `accuracy` and others under `accuracy` and `tone`, the inferred set covers both `accuracy` and `tone`.

Note the two similar file names. `_state.json` is an on-disk input that the adapter reads, and `metrics` can be left out there. `state.json` is what the adapter produces for the renderer that builds `report.html`, and in that v2 schema `metrics` is required.